**Spot the bug: three Claude Messages API puzzles**

**Puzzle 1.** A tool-using assistant saves space by keeping only the text blocks of each response and sending them back as the `assistant` message.

*Bug:* the history was altered. The next turn needs the previous response's `content` array as it came, followed by the next `user` message. During tool use, that includes the `thinking` and `tool_use` blocks.

**Puzzle 2.** A travel bot rewrites its `system` field on every request to show the current time, and it removes tools that seem unneeded.

*Bug:* parts of an already sent request changed. If `thinking` blocks go back to a model with preserved thinking after such edits, the API can return a 400 error. The `system` field, the `tools` and the messages already sent should stay the same for the rest of the conversation.

**Puzzle 3.** Both lists below go to Claude Sonnet 5.6 (`claude-sonnet-5-6`). One is rejected.

```json
[{"role": "user", "content": "Hi"},
 {"role": "assistant", "content": "Hello!"},
 {"role": "user", "content": "List three fruits."}]
```

```json
[{"role": "user", "content": "List three fruits."},
 {"role": "assistant", "content": "1."}]
```

*Bug:* the second list ends with a developer-written `assistant` message, which makes it a prefill, meaning text for Claude to continue. The hand-written `assistant` message in the first list isn't last, so it isn't a prefill. Only Claude 4.5 and earlier models accept a prefill. Every other model returns a 400 error, listed as "Prefill not supported" on the Claude API errors page. Going back to Claude Sonnet 4.5 doesn't help on Anthropic-operated platforms, where that model is retired and all requests to it fail.